**Q: If my org caps effort in Claude Code and my script passes a higher `--effort`, does it fail?**

It doesn't fail; it runs at the cap. Under an organization effort limit, naming a higher level with the `--effort` flag or the `/effort` command gets you the capped level, and the `/effort` picker leaves out levels above the cap.

Where you're told about it depends on how Claude Code runs. A plain-text `--print` run launched with `--effort` above the cap writes a warning to stderr stating the level you requested and the level applied. In interactive sessions, with `json` or `stream-json` output, or in background agents, the same warning is sent to the debug log. A script that uses JSON output therefore won't find it on stderr.